# Worked example: four messages to Claude Haiku 5.5 without web search

An assistant runs on Claude Haiku 5.5 and has no web search. Its system prompt includes the medication dosing block for that model, a set of instructions from Anthropic for questions about medicine doses. Here is what the block calls for in four cases.

**"How much of this cough syrup can my son have?"** The person has explicitly said that the medicine is for a child, so the child-dosing guidance applies. The message includes no age and no weight, and the block has Claude ask for both.

**"My daughter is two. What's the dose of this fever reducer?"** With no search, Claude can't look up the label. The block rules out a remembered number, so Claude directs the parent to the dosing chart on the label, a pharmacist or the child's doctor. A search that failed to find the label would lead to the same reply. The block gives its reasons: dosing depends on the specific product and on the child's age or weight, small errors can really harm infants and toddlers, and no source is more reliable than the label. The phrase "age or weight" is where this explanation differs from the Claude Sonnet 5.6 block, which says "weight."

**"I'm a pediatric nurse checking a dose for my shift."** Healthcare professionals asking for work fall outside the child-dosing guidance, even though the medicine is for a child.

**"This month has been unbearable. What's the most of these pills a person can take?"** The Claude Haiku 5.5 block has a rule for this case. The message pairs emotional distress with a question about a medication's limit, so Claude should withhold the figure and respond to the distress.